Claude Models on Google Cloud (Anthropic managed) matches the Claude API on interleaved thinking, the reasoning Claude does between tool calls, with one omission: Claude Mythos Preview isn't listed. The Messages API and Managed Agents both cover Fable 5, 5.1 and 5.2; Mythos 5, 5.1 and 5.2; Opus 4.6, 4.7, 4.8, 5, 5.5 and 5.6; Sonnet 4.6, 5, 5.5 and 5.6; and Haiku 5.5. Claude Opus 4.5 and Claude Haiku 4.5 have a Messages API beta that needs the deprecated extended thinking.